**Code review nitpick or real risk? A teammate flagged `nullable` in my Claude schema.**

*The request works on Claude Opus 4.7 today, so I was going to dismiss the comment.*

Your teammate has a point. `nullable` comes from OpenAPI and isn't a JSON Schema keyword. Structured outputs on Claude 5.5 and earlier models, Opus 4.7 among them, accepts most keywords from outside JSON Schema, which is why the request goes through now. Models later than Claude 5.5 return an error for them, so the schema shouldn't depend on that leniency.

A type array allows `null` in standard JSON Schema:

```json
{ "type": ["string", "null"] }
```

On Opus 4.7 each such parameter counts toward the limit of 16 union-type parameters per request.